**Turning a local folder into project context**

When the material Claude should work from already sits in a folder on your computer, that folder can serve as the context of a new Claude Cowork project. The setup asks you to pick the folder, then lets you enter a project name, a save location on the computer, instructions, and any extra files before you press "Create." In Cowork's project creation choices, this route is labeled "Use an existing folder."